The claim `platform` and the value `sub` each have a matching setting in a Keycloak realm that accepts workload authorization grants from a self-hosted Claude Managed Agents deployment. A client profile limits `platform` to `managed_agents`, and each agent's user stores the grant's `sub` as **User ID** in its identity provider link. If either value changes, grants fail until the administrator updates the profile or the links. The administrator should therefore have the deployment's operator report such a change before an upgrade.